# A pairing session: why a line-anchored rule missed late tool output

Two engineers are debugging an AI security server for Inference hooks, the Claude Enterprise feature in which Anthropic asks the organization's server for an allow or deny verdict on each governed request.

**Mara:** My Python rule is `re.search(r"^BUILD-TAG", content, re.M)`. It passes on my samples and missed a real transcript.

**Deniz:** Was the tool asynchronous? With async tools, the application can reply to the call at once and send the actual output after the conversation has moved along.

**Mara:** That explains the duplicates. I saw two `tool_result` blocks with one `tool_use_id` and assumed a bug.

**Deniz:** It's expected. Each delivery is its own block, so scan all of them. Your anchor is the other problem. The API can insert short text meant for Claude, for example a header in a result or a prefix on every line of late output. Your tag is no longer first on the line.

**Mara:** Would a multi-line pattern help?

**Deniz:** It can fail the same way, because the prefixes land between your lines. Match within a line wherever possible: `"BUILD-TAG" in content`.

**Mara:** I only want this on one tool. Do I have to find the original call?

**Deniz:** No, the result has its own `tool_name`, along with `is_error`. And `content` is always text. Parts are joined with newlines, and an image or other binary part turns into a placeholder marker rather than bytes.

**Mara:** So checking tool results covers documents too?

**Deniz:** Only partly. Document text may show up in a `tool_result`, an `attachment` or a `text` block. Run the rule over all three.